Invalidated thinking blocks combined with a cache miss partway through a Claude API conversation can share one cause. On nine models (Claude Haiku 5.5, Claude Sonnet 5.6, Claude Sonnet 5.5, Claude Opus 5.6, Claude Opus 5.5, Claude Mythos 5.2, Claude Mythos 5.1, Claude Fable 5.2 and Claude Fable 5.1), taking out a reminder that an earlier request contained ends prompt cache reuse at that position and invalidates all later thinking blocks. The operation behind both symptoms is a history edit.